Kenji, who prepares the desktop configuration for a logistics firm, wants each employee to be prompted about settings that bootstrap delivers. He opens Setup after an update and finds that the familiar control looks different.

Claude Desktop v20.10192.0 (2026-12-29) changed "Trust bootstrap-delivered settings" in Setup for third-party (3P) deployments into a menu with three choices: Not set, Trust, and Ask each user. Administrators who wanted users to be asked had two steps to take. First, pick Ask each user in the menu. Second, export the profile again. For Kenji's goal, Ask each user is the right choice, and the work is finished only once he has exported the profile again with that choice in it.